The `model` parameter of a `https://claude.ai/code/new` link, which names a model for a new Claude Code session, is not always honored. The Claude mobile app ignores it and keeps the person's default model in three cases: they can't choose the linked model in their model picker, their organization sets the model for them, or the linked model supports Auto mode (a permission mode) while their default model doesn't. On some Android accounts, the app additionally ignores any linked model that doesn't support Auto mode.

```text
https://claude.ai/code/new?model=claude-sonnet-5-5
```